The thread list, `GET /v1/sessions/{sid}/threads`, is the diagnostic call for live previews that fail to appear in Claude Managed Agents (beta). Previews (`event_start` and `event_delta` events, requested with `event_deltas[]`) cover only the thread that a connection reads. If a connection did opt in and receives buffered events with no previews, the turn ran on another thread. List the session's threads to find which one ran, then open that thread's own stream at `GET /v1/sessions/{sid}/threads/{tid}/stream` with previews requested.